**Q: I run an MCP server on my laptop over stdio and packaged it as a desktop extension. Can I just point Claude Tag at it?**

No. Claude Tag can't connect an MCP server that runs on a person's machine over stdio, and packaging the server as a desktop extension doesn't change that. Claude Tag sessions run in a cloud sandbox that Anthropic hosts, not on your laptop or anyone else's computer. A custom MCP server for Claude Tag has to be a remote endpoint that Claude can reach at a URL over the internet. Host your server as a remote endpoint first, and then have an admin connect it from **Organization settings > Claude Tag**.